A Claude Code plugin hook can read its plugin's `.claude/<plugin-name>.local.md` settings file. The bash hook example in the plugin-dev toolkit's plugin-settings skill begins with an existence test before reading anything. If `.claude/my-plugin.local.md` is absent, the plugin counts as not configured, and the script runs `exit 0` to skip the hook.

```bash
# Check if plugin is configured
if [[ ! -f ".claude/my-plugin.local.md" ]]; then
  exit 0  # Not configured, skip hook
fi
```